`zoomSdk.config()` is the call that initializes the Zoom Apps SDK (`@zoom/appssdk`) in a web app running inside the Zoom client. The app awaits it and passes an object with a `capabilities` array and a `version`. In its npm quick start, the Zoom plugin's `zoom-apps-sdk` skill requests four capabilities and sets the version to `'0.16'`:

```javascript
import zoomSdk from '@zoom/appssdk';

const configResponse = await zoomSdk.config({
  capabilities: [
    'shareApp',
    'getMeetingContext',
    'getUserContext',
    'openUrl'
  ],
  version: '0.16'
});
```